**How a Claude Tag sandbox reaches the network**

Claude Tag, which brings Claude into Slack, does channel work in an isolated sandbox. A network request is any traffic that the sandbox sends to a host, such as an API call, a `curl` fetch or a package install. Claude can make one only when the destination host is permitted by one of three settings, called the allow layers.

The first layer is a domain entry, a hostname added to a bundle (a named set of access) that applies to the channel. Requests to that host pass with no credential. The second is a connector, a credential that applies to the channel. Requests that match its allowed websites pass with the credential attached, unless a domain entry takes priority, as one can over a federated connection. The third is the channel's environment, the compute configuration in which its sessions run. An environment has its own network access setting, which starts at **Limited access**, a level that covers common package registries. Hosts that the environment allows are reached with no credential.

Agent Proxy injects connector credentials at the network boundary, outside the sandbox. A request to a host that hasn't been allowed is blocked, not sent.

The outcome for an unlisted host depends on hosting. In an Anthropic-hosted environment, a host that none of the three layers allows stays unreachable. A self-hosted Agent Proxy refuses any request to a host that no domain entry or connector allows, apart from a few cases, such as the Anthropic hosts allowed by default.

Web search stands outside this scheme. Searching happens on Anthropic's servers rather than in the sandbox, so none of the three layers governs it.